# Four places to limit processes and threads on a Claude Code self-hosted runner

A self-hosted environment runs Claude Code cloud sessions on runners that you deploy inside your own network. The feature is in public beta on Team and Enterprise plans. Each session is a Claude Code process plus whatever it starts, such as builds and test suites, and all of that counts against the process limit that applies to the runner. When sessions reach the limit, the kernel refuses new processes and threads, and the refused call returns `EAGAIN`.

Three of the four limits are values of `pids.max`, the file that holds a cgroup's limit. All four count threads as well as processes. They differ in where you set them and in what shares them.

**Kubernetes.** The setting is `podPidsLimit` in the kubelet configuration of the nodes that run runners. A Pod spec has no way to set it. The containers of one Pod share the limit.

**Docker.** Pass `--pids-limit`, or write `pids_limit` in a Compose file. The limit covers one container.

**systemd.** Set `TasksMax` on the runner's unit, and the limit covers that one unit. Leaving it unset doesn't remove the limit, because systemd then applies `DefaultTasksMax`. That default is 15% of whichever is lowest among `kernel.pid_max`, `kernel.threads-max`, and the root cgroup's `pids.max`.

**`ulimit -u`.** You set this one in the shell or service that starts the runner. Its scope is a user ID, so everything on the host that runs as the runner's user shares it. It isn't enforced for root, so it doesn't constrain a runner started as root.